# Worked example: testing a web form with Claude Code

A developer wants Claude Code to exercise a checkout form in a browser, and wants a higher effort level for this job only.

She starts with the browser. The `--chrome` flag enables Chrome browser integration, which is meant for web automation and testing:

```bash
claude --chrome
```

Next she chooses an effort level. `--effort` accepts `low`, `medium`, `high`, `xhigh`, `max`, or `ultracode`, and the levels actually available depend on the model. She picks `high`:

```bash
claude --chrome --effort high
```

Her settings already contain an `effortLevel` value, and she does not need to edit it. On the main conversation's model, `--effort` overrides both the `effortLevel` and `modelSettings` settings for this one session. The choice doesn't persist, so a later `claude` launch without the flag is back on her saved settings.

Later she considers `ultracode` for a harder bug. That option differs from the other five, because it requests `xhigh` effort and turns ultracode on as well. It requires Claude Code v2.1.203 or later, so she runs `claude update`, which updates to the latest version, before trying it:

```bash
claude update
claude --effort ultracode
```

As with `high`, the `ultracode` choice holds for the current session alone.